**Q: Can the Claude Agent SDK Kubernetes hosting cookbook keep session history in external storage rather than on a volume?**

Its second option for durable sessions does this by mirroring `/data`, the directory holding transcripts, to external storage with the SDK's `SessionStore`. The write to local disk still happens first. The store acts as a mirror, and `mirror_error` is non-fatal. The *Making it production-ready* section of the cookbook's notebook describes this approach. It isn't ready to switch on, though: it needs a small hook in `server.py` that the cookbook doesn't yet include. The other option, a PersistentVolumeClaim mounted at `/data`, works with `server.py` unchanged.